Renata runs digital strategy at a mid-sized biotech, and her leadership has asked two things: how ready the company is to use AI, and what it should do next. She wants both a way to measure readiness and written advice suited to regulated work.

Anthropic's Life sciences AI adoption index page, at claude.com/solutions/life-sciences/ai-adoption-index, offers life sciences organizations both. The first resource is the AI Adoption Assessment, a questionnaire that the organization takes. The second is a downloadable step-by-step guide to building, piloting and scaling AI in regulated science. Anthropic's stated reason for offering them is that "AI is moving faster than most implementation playbooks." Renata can take the assessment on that page and download the guide from the same place.